**PHP `RefusalFallbackMiddleware` and history cleanup**

`RefusalFallbackMiddleware` is the PHP Claude SDK's client-side refusal fallback middleware (beta). It removes `fallback` blocks, the markers of a model handover, from history. On streaming requests, it also removes unanswered `tool_use` blocks from a turn that has a `fallback` block. You leave out the other blocks before the last `fallback` block yourself, such as thinking blocks, `connector_text`, and each `server_tool_use` with no result.